**`notGranted` (srt Windows profile grant)**

`notGranted` is a category in the report of the profile read grant in Anthropic Sandbox Runtime (srt) on Windows (alpha). It marks an object that was to be made readable but whose access list cannot be written. The object stays unreadable to sandboxed commands. Where it is a directory whose children are granted one by one, nothing beneath it is granted either. The report is available through `srt-win profile status` and `getWindowsProfileReadStatus()`.